A Claude apps gateway uses a page size of 20 when you list configured caps at `/v1/organizations/spend_limits` or resolved caps and spend at `/v1/organizations/spend_limits/effective` without choosing a size. The mutation trail at `/v1/organizations/spend_limits/audit` defaults to 100 instead. Any of the three can return smaller or larger pages, from as few as 1 to as many as 1000, when you pass the `limit` parameter.

```
GET /v1/organizations/spend_limits/effective?limit=50
```